**Question:** So I changed some settings, regenerated our Claude Office add-in manifest and re-uploaded it. Microsoft 365 accepted it, yet users see no difference. A colleague says it's a caching thing and I need a higher version number. Is she right?

**Answer:** She is right. Microsoft 365 caches the manifest by its ID and version, which explains a re-upload that is accepted while nothing changes. Edit the `<Version>` element in `manifest.xml` so that its fourth segment is higher than the deployed one, for example going from `1.0.0.9` to `1.0.0.10`. The claude-for-msft-365-install plugin's manifest command then calls for re-validating the edited file:

```bash
npx --yes office-addin-manifest validate manifest.xml
```